**Worked example: adding a group to a Claude Enterprise organization**

Suppose Pluto, the example company in Claude Academy's Claude Enterprise deployment course, adds a group. Changing one setting cascades to the decisions below it, so four items must exist before anyone in the new group goes live. Pluto's existing answers give the context for each.

**Surface grant.** A surface is a Claude product that members work in. Pluto gives Claude chat and Claude Cowork to every group. Claude Code went to Engineering and Platform first, and the regulated payments-eng group waited for it until visibility reporting was in place.

**Connector scope.** Pluto scopes connectors per group, so the new group needs its own scope. For payments-eng, connectors are read-only. Holding back Claude Code and write-access connectors for that group avoids escalations without significantly impacting adoption.

**Spend cap.** The new group's cap joins Pluto's other spend controls: an organization ceiling, group caps sized to typical usage, a mid-range default model, and a monthly review of spend caps and requests. Per-member overrides came only after the first usage review, for the handful of Platform engineers running well above their group.

**Dashboard filter.** Pluto reads adoption group by group to see whether every unit is on track by quarter's end, and the filter brings the new group into that view. The rest of the visibility setup feeds the Compliance API into the existing security review and sends telemetry to the observability stack. Pluto turns this record on before members are in, so a question from Payments & Trust, its regulated function, gets evidence instead of an escalation.